Anyone looking for the debug logs of a Remote Control session after updating to Claude Code 2.1.326 (November 16, 2026) needed to check a different location. The release changed where the session debug logs produced under `--verbose` were written. Their new place was the `child-logs` folder inside `~/.claude`, with the full path `~/.claude/child-logs/`.